During code review of a Zoom login flow, a security engineer named Hana asks how the app guards against a forged request arriving at its callback route.

The Zoom plugin for Claude, a partner-built plugin in Anthropic's knowledge-work-plugins repository, addresses this in its guide "Building a SaaS App with Zoom OAuth Integration". The guide uses the OAuth `state` parameter to prevent CSRF (cross-site request forgery) attacks:

```javascript
const state = crypto.randomBytes(16).toString('hex');
req.session.oauthState = state; // Verify in callback
```

The app generates 16 random bytes, converts them to hex, and stores the value in the user's session. The same value travels as `state` in the redirect to Zoom's authorization page, and the app verifies it in the OAuth callback. Hana can check that the team's code does all three things: generate, store and verify. The guide refers to `oauth/concepts/state-parameter.md` for more detail.